**Q: Gateway and proxy behavior for MCP: Enterprise IG or Gateways IG?**

Both, because the two Model Context Protocol (MCP) groups overlap directly on gateway and proxy behavior patterns. The split is in what each contributes. The Enterprise Interest Group (IG) supplies the enterprise deployment context, such as how MCP traffic is routed through API gateways, load balancers, reverse proxies and security proxies in large organizations. The Gateways IG focuses on technical gateway specifications. Deployment experience from an enterprise rollout suits the Enterprise IG, and technical specification questions about gateways suit the Gateways IG.